**Q: Which key, and how fast can I go, for creating plugins over the Claude API?**

Create Plugin (`POST /v1/organizations/plugins`, part of the Plugins API for Claude Enterprise organizations) accepts an Admin API key carrying the `write:plugins` scope. The rate limit is 60 requests per minute, counted per organization.

That allowance is not reserved for creates. Every Plugins API request that creates, changes, or deletes something draws on the same 60 per minute, so a job uploading new Plugins and another job updating existing ones in the same organization share one limit. Claude Platform (Claude Console) organizations and organizations with HIPAA readiness enabled do not have the Plugins API.